**Q: Our unattended `claude -p` job failed overnight with "Configuration error in /home/user/.claude.json". Can it recover by itself next time?**

It can on Claude Code v2.1.348 or later. Set `CLAUDE_CODE_RESTORE_CONFIG_FROM_BACKUP`, and `claude -p` can restore a backup of the file and keep running.

The error means Claude Code couldn't parse `~/.claude.json`, the file containing your account details, MCP servers, and per-project state. By default, a non-interactive start such as `claude -p` exits with code 1 when that happens, which is why the job stopped. The line reads `Configuration error in` followed by the file's path and the JSON parser's message.